Gusto is read twice by the month-end-prep skill in Anthropic's Small Business plugin. The first read, `list_payrolls`, takes `include=totals` and is filtered on `check_date` within the month. The second, `list_contractor_payments`, takes `start_date` and `end_date` set to the first and last day of the month, plus `group_by_date=true`. The fields used from each:

```
list_payrolls
  totals.gross_pay
  totals.employer_taxes
  totals.employee_taxes
  totals.net_pay
  check_date

list_contractor_payments
  total.wages
  total.reimbursements
```